Claude Code's effort keyboard shortcuts raise or lower the effort level one step from the prompt input. When you connect with a Claude subscription or an Anthropic API key, they need Claude Code v2.1.311 or later, and the session must be one that fetches feature flags. The `Ctrl+X =` and `Ctrl+X -` variants have a higher minimum: v2.1.323 or later. `Shift+Up` and `Shift+Down` are the other pair and carry no such added minimum.